An events agency uses an agent that operates a ticketing website by screen, mouse and keyboard. After a move to Claude Sonnet 5.6, it stops with a 400: `does not support tool types: computer_20251124`.

The `computer_20251124` tool is rejected on Claude Opus 5.6 and Claude Sonnet 5.6, on Claude Opus 5.5 on the Claude API, and on Claude Fable 5.2 and Claude Mythos 5.2 everywhere except Amazon Bedrock. Its replacement is the computer toolset, declared with a type alone:

```json
{"type": "computer_toolset_20260801"}
```

The request needs no beta header, and the definition has no `name` and no display size, so the developer removes those leftovers. Changing the definition is only part of the work. The agent loop must also be updated to handle calls to the toolset's member tools.